**Lookup table: encrypted or not?**

*I'm adding an `is_encrypted` flag to our internal model list for the Claude API advisor tool (beta). Which rows get `true`?*

Twelve models get it. When one of them is the advisor (the `model` inside the tool definition), the `advisor_tool_result` block's `content` is `advisor_redacted_result`, holding `encrypted_content` and `stop_reason`:

| Family | Versions with encrypted advice |
|---|---|
| Claude Haiku | 5.5 |
| Claude Sonnet | 5.5, 5.6 |
| Claude Opus | 5, 5.5, 5.6 |
| Claude Mythos | 5, 5.1, 5.2 |
| Claude Fable | 5, 5.1, 5.2 |

Claude Opus 4.8 is an example of a plaintext advisor, returning `advisor_result` with `text`. The flag is useful for planning, but parsing code should still switch on the `content` type, since a failed consultation yields `advisor_tool_result_error` instead.